**The `/memory` command in Claude Code**

`/memory` opens the CLAUDE.md and auto memory files in Claude Code so that you can edit them:

```
/memory
```

Both kinds of file load into the context window before you type anything in a session. The command pairs with `/context`, which has a different job: `/context` shows which CLAUDE.md and auto memory files loaded as part of its usage breakdown, while `/memory` is the one for making changes to them.